# Defaults, access and effort caps in Claude Enterprise: a comparison

Suppose an admin wants to control use of Claude Fable, Anthropic's most advanced generally available model. Fable has Very High token intensity and is meant for the hardest open-ended work, such as deep research, complex analysis and long-running agentic work. Claude Opus has High intensity, handles complex reasoning, research, writing, analysis, coding and multi-step tasks, and is a strong default for most roles. Three settings are available.

**A default sets the starting point.** The organization's default model applies to new conversations in chat, Claude Cowork, the unified Claude experience, Claude Code (CLI 2.1.199 or later) and Claude for Microsoft 365. A product that lacks the chosen model uses Anthropic's recommended default. For the Claude Code CLI and IDE, a model pinned through managed settings takes precedence.

**Model access decides what can be picked.** At the organization level a model is on or off for everybody, including Owners and Admins, and turning it off clears it from every picker. For members on Custom roles, each role grants a subset of the enabled models and can't restore one that the organization disabled. A member whose groups carry different custom roles receives every model any of those roles grants, as long as it is enabled org-wide.

**An effort cap limits thinking per response.** A role can cap the maximum effort level its members select, per model. An organization-wide cap is the highest level any role can allow. With multiple roles, the highest cap applies.

Access and effort restrictions are enforced in most Claude products, but not yet in Claude in Chrome or Claude Security.